# Comparing the ShipBob Connector's Inventory, Order and Product Tools

The ShipBob connector for Claude has three large groups of tools, the named operations that Claude can call on a merchant's ShipBob account. The groups differ in size and in how their names refer to identifiers.

| Group | Tools | Identifier endings in the names |
|---|---|---|
| Inventory | 8 | `-by-inventoryid` |
| Orders | 6 | `-by-orderid`, `-by-shipmentid`, `-by-orderid-shipmentid` |
| Products | 7 | `-by-productid`, `-by-id` |

**Inventory** is the most regular group. Its four base tools are `inventory-get-inventory`, `inventory-get-inventory-level`, `inventory-get-locations` and `inventory-get-lots`. Every one of them has a counterpart with the same ending, so `inventory-get-lots` is matched by `inventory-get-lots-by-inventoryid`.

**Orders** leans most heavily on identifiers. Only `orders-get-shipping-method` has none in its name. Logs come as `orders-get-logs-by-orderid-shipmentid` and `orders-get-logs-by-shipmentid`, and timelines follow the same split with `orders-get-timeline-by-orderid-shipmentid` and `orders-get-timeline-by-shipmentid`. The sixth tool, `orders-get-store-order-json-by-orderid`, is the one whose name mentions an order ID alone.

**Products** mixes the two patterns. Two tools are paired: `products-get-product` goes with `products-get-product-by-productid`, and `products-get-taxonomy` goes with `products-get-taxonomy-by-id`. Another two appear only with an identifier ending, namely `products-get-variants-by-productid` and `products-get-parent-by-id`. The last, `products-get-packaging-requirement`, appears only without one.